A tunnel token is one of two runtime credentials for the tunnel stack, the proxy and cloudflared containers behind an MCP tunnel on Claude Platform (research preview). It authenticates cloudflared's outbound connection. The second credential, a server certificate signed by a CA registered on the tunnel, is presented by the proxy during the inner TLS handshake with Anthropic's back end. Both reach the stack in one of two ways: programmatic access or manual provisioning.